**Q: My teammates vanished from the Claude Code agent panel after they finished up. Did they get shut down? Do I have to spawn them all over again?**

They are only hidden. With Claude Code's experimental agent teams, an idle teammate keeps its row in the agent panel as long as any teammate or subagent is still working, so you can select it to read its transcript or give it more work. When every agent in the panel has gone idle, the idle rows hide after 30 seconds. A hidden teammate is still running and still addressable, so there's no need to respawn it. Its row comes back on that teammate's next turn.